Working with Claude in a spreadsheet through Claude for Excel is, at present, not eligible for zero data retention. Neither is work done in the product interfaces of Claude Teams or Claude Enterprise, apart from a separate offering for Claude Code on qualified Claude Enterprise accounts. All three appear among the exclusions from Legacy ZDR, Anthropic's legacy zero data retention arrangement. Contract terms or an Anthropic account representative give the most up-to-date eligibility.